**When exactly am I supposed to obey `x-should-retry` while handling `registration_pending`?**

From the second such response onward. After the first `registration_pending` from the Plugins API, which means that the files were stored but their skills were not registered with claude.ai, you upload the same files again whatever the header says. If that re-upload also returns `registration_pending`, its `x-should-retry` header decides:

* **`true`:** The server treats the failure as temporary. Wait for the time in `retry-after` and upload again. Every upload stores one more version, so set a limit of your own and stop there.
* **`false`:** Stop uploading and contact support with the `request_id`.